A community theatre asks Marcus, its volunteer developer, for a Linux program that keeps a copy of an online rehearsal, broadcasts it to an outside audience, and turns the dialogue into text as it is spoken. He wants to know which call begins each one.

In the Zoom Video SDK for Linux, each feature has its own helper taken from the SDK object. The Zoom plugin in anthropics/knowledge-work-plugins lists `getRecordingHelper()->startCloudRecording()` for recording, `getLiveStreamHelper()->startLiveStream()` for an RTMP live stream, and `getLiveTranscriptionHelper()->startLiveTranscription()` for real-time speech-to-text:

```cpp
sdk->getRecordingHelper()->startCloudRecording();
sdk->getLiveStreamHelper()->startLiveStream("rtmp://...", "stream-key", "broadcast-url");
sdk->getLiveTranscriptionHelper()->startLiveTranscription();
```

The plugin's examples check permission first: `canStartRecording()` and `canStartLiveStream()` are compared with `ZoomVideoSDKErrors_Success`, and `canStartLiveTranscription()` returns a `bool`.